**My claude.ai login expired mid-project. Can I just pay through my Claude Console account instead, and are there catches?**

You can. Claude Code lets you move to Claude Console billing after the login expires, with no need to sign in to claude.ai again. Keep two things in mind first.

Continuing an existing conversation after the switch sends that conversation's earlier messages to your Console organization, so it isn't only new prompts that go there.

On a Team or Enterprise plan, check with your administrator before switching. Your organization may restrict which credentials you're allowed to use with Claude Code.

The switch is made by setting `ANTHROPIC_API_KEY` or `ANTHROPIC_PROFILE` in your terminal or CI job and restarting Claude Code there.